`client.beta.deployment_runs.list` in the Python SDK returns the deployment runs, meaning the records of trigger attempts, for a Claude Managed Agents (beta) scheduled deployment. Pass `deployment_id` and iterate over the result. Printing `run.session_id or run.error.type` shows the session for a success and the error type for a failure. Adding `has_error=True` narrows the list to failed runs, whose `run.error.type` and `run.error.message` explain the problem.

```python
for run in client.beta.deployment_runs.list(
    deployment_id=deployment.id,
):
    print(run.created_at, run.session_id or run.error.type)
```